**`@modelcontextprotocol/client` and `mcp`: installing the SDKs**

`@modelcontextprotocol/client` is the TypeScript package and `mcp` is the Python package to install when building a Model Context Protocol (MCP) client that uses client credentials authentication, meaning machine-to-machine access with no user approving it in a browser. Installing the SDK is the first step; creating a provider and connecting comes next.

```bash
# TypeScript
npm install @modelcontextprotocol/client

# Python
pip install mcp
```